`"source": {"type": "url", "url": ...}` inside a `document` block tells Claude's Messages API where an online PDF is located. With the Anthropic Python SDK, a `text` block after it carries the question. The call works only on platforms that allow URL sources, and only if an organization admin has not turned off PDFs by URL.

```python
import anthropic

pdf_url = "https://assets.anthropic.com/m/1cd9d098ac3e6467/original/Claude-3-Model-Card-October-Addendum.pdf"
question = "What are the key findings in this document?"

client = anthropic.Anthropic()
message = client.messages.create(
    model="claude-opus-5-6",
    max_tokens=1024,
    messages=[
        {
            "role": "user",
            "content": [
                {"type": "document", "source": {"type": "url", "url": pdf_url}},
                {"type": "text", "text": question},
            ],
        }
    ],
)
print(message.content)
```